Check 2 of the `modernize-preflight` command in the code-modernization plugin for Claude Code covers analysis tooling. Claude checks each tool's availability with `command -v`, notes its version and what degrades without it, and gives the platform's install one-liner for anything missing. `scc` (or `cloc`) is used by the plugin's assess step; without it, lines of code (LOC) and complexity fall back to `find` + `wc`, and the COCOMO index gets coarser. `lizard` is used by `assess --portfolio`; without it, complexity is estimated from decision-keyword counts.